**For the follow-up call after a search tool runs, can I send just the tool result and skip Claude's earlier turn? It seems redundant.**

No, the `messages` list for the Messages API needs three entries in order: the user's question, Claude's assistant turn (`response.content` from the first call), and a user message carrying the `tool_result` with your `search_result` blocks. In Python, with the question already in `messages`, `tool_use` as Claude's tool call block and `tool_result` as your list of search results:

```python
messages.append({"role": "assistant", "content": response.content})
messages.append({
    "role": "user",
    "content": [
        ToolResultBlockParam(
            type="tool_result",
            tool_use_id=tool_use.id,
            content=tool_result,
        )
    ],
})

final_response = client.messages.create(
    model="claude-opus-5",
    max_tokens=1024,
    messages=messages,
)
```

That second call produces the final answer, with citations if the blocks have them enabled.